**Who decides when each feature is used?**

During a design review, an IT administrator at a university asks a plain question about a planned AI integration: when something happens, was it the person, the app or the model that set it off? The developers give three different answers.

All three can be correct, because the Model Context Protocol (MCP) assigns control separately to each server primitive, meaning each building block that a server provides. The MCP specification version 2026-07-28 summarizes this as a control hierarchy. Prompts are user-controlled: interactive templates invoked by user choice. Resources are application-controlled: contextual data that the client attaches and manages. Tools are model-controlled: functions exposed to the LLM to take actions.

The administrator can now label every planned feature. A menu option belongs to the user, attached file contents belong to the application, and file writing belongs to the model.